An API key, token or service-account credential for a non-MCP service can reach its destination without the agent ever reading it. In Claude Managed Agents the decision begins with the environment. For a cloud environment, check first whether a vault `environment_variable` credential does the job, since that is the first-class option there. In a self-hosted sandbox, where such credentials are not yet supported, or whenever the vault approach is unsuitable for another reason, declare a custom tool and execute it host-side.